**Claude Opus 5.6 on Google Cloud's Agent Platform: usable in Claude Desktop without data sharing?**

Only if your Google Cloud project is approved to use it with zero data retention. Claude Opus 5.6 is one of the Claude models that require data sharing on Google Cloud's Agent Platform unless that approval is in place.

This matters because of what data sharing does. Claude Desktop on third-party (3P), which routes inference through your chosen provider, otherwise sends no user data, prompts, or completions to Anthropic on this platform. With data sharing turned on for a model, Anthropic has access to users' prompts to that model and to its responses, including any protected health information (PHI) they contain.